An IT manager at a contract research organization hears two wishes from staff. Some want Claude available inside the document or spreadsheet that they already have open. Others want it to find an old email thread or a file on a shared site. He asks whether these are the same feature.

Both belong to Claude for Microsoft 365, and they arrive through two mechanisms. Add-ins put Claude inside Word, Outlook, Excel and PowerPoint. The M365 connector lets Claude search Outlook, Teams, SharePoint and OneDrive. The first group of staff therefore needs the add-ins, while the second needs the connector. Outlook appears on both lists: an add-in places Claude inside the app, and the connector lets Claude search it.